# Handoff sheet: from cloud admin to Organization Admin for Enterprise Frontier Safeguards

Connecting a storage bucket for Enterprise Frontier Safeguards (EFS), in beta on Claude Platform, takes two roles. This sheet marks where one role's work stops and the other's begins.

## Agreed by both, before setup starts

- The cloud service is chosen: Amazon S3 or Google Cloud Storage.
- The cloud account is chosen, along with a supported region.
- Whoever pays the cloud bill knows that Anthropic reads and writes the bucket from its own regions, and that this can affect the network transfer costs billed by the cloud provider.

## Cloud admin

The cloud admin runs a setup file obtained from the Claude Console, for whichever storage service was chosen. Running it does three things: it creates the bucket, creates a key, and gives Anthropic access.

## Organization Admin

The rest happens in the Claude Console. The Organization Admin connects the bucket, turns on EFS for each workspace that should use it, and attaches any key.

## Stop point before attaching a key

A customer-managed key, meaning an encryption key that the customer manages, is optional for EFS. The Organization Admin should get an explicit decision before attaching one, for these reasons:

1. The attachment is permanent and can't be undone.
2. It can permanently turn on Access Transparency, which records Anthropic personnel access to the data that the feature covers.
3. Some features are turned off once the key is attached.